Before letting his podcast team install a plugin for testing synthetic host voices, a production manager asks what it can actually do on their behalf. Could it post something publicly, message people, or alter who has access?

The Claude marketplace listing for Woodstitch — Human TTS & Voice AI Evals answers this directly. Some of its tools do act on the user's account: `create_eval` creates and prices a study at no charge, `start_eval` spends account credit up to the quote the user approved, `cancel_eval` stops a study, and `delete_file` deletes an uploaded file. The listing then states: "No tool sends messages, publishes, or changes access." By the listing's account, then, the effects the manager should plan for are study creation, credit spending within an approved quote, cancellation and file deletion, while messaging, publishing and access changes are outside what the Woodstitch tools do.